Testing Claude prompt caching with a tiny sample prompt can make the feature look broken. Consider this system block, only a few tokens long:

```json
"system": [
  {"type": "text", "text": "Answer briefly.", "cache_control": {"type": "ephemeral"}}
]
```

The marker is valid and the Claude API raises no complaint, yet `cache_creation_input_tokens` comes back as 0. With nothing else ahead of it, the prefix is simply too short. The smallest length that gets cached varies by model, from 512 tokens at the low end to 4096 at the high end, and is called the minimum cacheable prefix.